**404 on installation settings for a plugin that clearly exists**

*The plugin is one a teammate owns in our Claude Enterprise org. Calling `/installation_settings` on it gives 404. Wrong ID?*

The ID may be correct, because ownership alone explains this. Installation settings, which control who can use a plugin, exist for organization-owned plugins only. The Plugins API installation-settings endpoints under `/v1/organizations/plugins/{plugin_id}/installation_settings` answer `404` when the plugin is member-owned.

A member-owned plugin has shares instead, which describe who its owner has shared it with. Read them with:

```
GET /v1/organizations/plugins/{plugin_id}/shares
```

Shares are read-only in the Plugins API. So check ownership first: use installation settings for the organization's plugins and shares for members' plugins.